**Troubleshooting: symptoms during an Agent Proxy key replacement**

These entries apply to Claude Code's self-hosted Agent Proxy while its key is being replaced.

**`/readyz` returns 503 just after the old key is revoked (VM).** Revoking a key in **Organization settings > Cloud environments** normally makes a VM proxy pick up the new key without restarting, and its readiness endpoint can answer 503 for a short time meanwhile. Request it again and look for a steady `200`.

**The script printed `Saved`, but the old key was already bad (VM).** The key script writes the pasted key to the existing key file:

```bash
sudo -u agent-proxy bash /usr/local/sbin/save-agent-proxy-key
```

When the previous key was wrong, expired, or revoked before the save, a restart is the next step:

```bash
sudo systemctl restart agent-proxy
```

**It is unclear whether the new key is accepted.** Run the health check on the proxy's VM, using the account and path from your systemd unit:

```bash
sudo -u agent-proxy -H /var/lib/agent-proxy/.local/bin/claude self-hosted-agent-proxy doctor --key-file /etc/agent-proxy/agent-proxy-key
```

Success is an `API:` line ending in `answered and took the agent proxy key`. In a planned replacement, leave the old key unrevoked until you see it.

**A runner exited during a Kubernetes rollout.** A proxy that is down for longer than a runner's lease can cause that runner to exit, interrupting its sessions. The Kubernetes sequence is to confirm both proxy-pod conditions still hold for the cluster, store the key in a new Secret, point the pod at it, and roll out the changed spec. Check the key only after the rollout finishes.